**Shape of the Python webhook handler**

*Bytes and a header dict come in from my framework. What does the function look like that decides whether my self-hosted Claude Managed Agents worker should start?*

Decode the raw body, verify it along with the headers, and branch on the event type:

```python
async def handle(raw: bytes, headers: dict[str, str]) -> dict:
    event = client.beta.webhooks.unwrap(raw.decode(), headers=headers)
    if event.data.type != "session.status_run_started":
        return {"status": "ignored"}
    asyncio.create_task(drain())  # keep a reference if your framework may GC it
    return {"status": "accepted"}
```

Here `client` is an `anthropic.AsyncAnthropic` built with the environment key as `auth_token`, and `drain()` is your coroutine that polls the work queue and passes each claimed item to `handle_item()`. Only `session.status_run_started` launches it and gets `{"status": "accepted"}`. Every other event type is answered with `{"status": "ignored"}`.